**Building my first agent here! Can Claude Managed Agents talk to an MCP server that's private to my network?**
*And are there model limits or headers I should know about?*

Yes, through MCP tunnels on Claude Platform, which connect a workspace to private Model Context Protocol (MCP) servers. Claude Managed Agents supports them for all models, at research preview status. The required beta headers for the feature (`mcp-client-2026-11-21`, `mcp-client-2026-09-15`, or `mcp-client-2025-11-20`) are listed for the Messages API only, and Managed Agents isn't named for them. In the Claude Console, create a session on the Sessions page, select **Create new agent**, and open the **MCP server** dropdown under **MCP servers**. Tunnels in that workspace with at least one active certificate appear first. Pick yours, then fill in **Subdomain** and **Path**.